On her first week at a design agency, a project coordinator tries to add Claude to her browser, but the sign-in never completes. The agency has a Team plan.

For a Claude in Chrome extension that won't install or sign in, the checks are these:

- Verify that the account has an active paid plan subscription: Pro, Max, Ultra, Team, or Enterprise.
- On a Team or Enterprise plan, confirm with the admin that the extension is enabled for the organization.
- Clear the browser cache and cookies for claude.ai.
- Sign out of the Claude account and sign back in.

Because she is on a Team plan, the admin check applies to her, so she should ask the agency's admin whether the extension is enabled. Someone on Pro, Max, or Ultra would skip that item and work through the other three.